`AudioRawData` and `YUVRawDataI420` head the raw data interfaces of the Zoom Video SDK for Windows: the first handles 16-bit PCM audio and the second handles YUV data in I420 format. The partner-built Zoom plugin's class list (anthropics/knowledge-work-plugins) names four more. `YUVProcessDataI420` is YUV processing data, `IZoomVideoSDKRawDataPipe` is the video/share raw data pipe, `IZoomVideoSDKRawDataPipeDelegate` is the video/share raw data sink, and `IYUVRawDataI420Converter` is the I420 YUV converter.